Years of growth left Ngozi's team maintaining a very large Model Context Protocol (MCP) server, along with a home-made scheme for bundling tools into sets. The scheme works, but only her team's own client understands it, and she would rather rely on something shared.

One goal of the MCP Progressive Disclosure Working Group addresses people in her position. Under the heading of evangelizing standards, the group invites feedback from developers and maintainers of large MCP servers and clients, so that they migrate away from bespoke implementations toward standardized extensions. The group explores how MCP primitives (Tools, Resources, Prompts, Tasks) might be organized beyond flat lists, with strategies such as grouping, tool-search and code-mode.

Migration is invited rather than imposed, since the group cannot require specific client or server behavior. Ngozi can explain what her scheme does in GitHub Discussions on modelcontextprotocol/progressive-disclosure-wg.